**`extraKnownMarketplaces` for network locations**

`extraKnownMarketplaces` is the Claude Code setting under which you declare a plugin marketplace, a catalog Claude Code installs plugins from. Declaring one there lets you keep it on a network location, which would otherwise get it reported as `is added but ignored`. Placement matters: the declaration has to be in your user settings or in managed settings. One written in a repository's `.claude/settings.json` or `.claude/settings.local.json` isn't counted for this purpose.